**Removing `sessionRetentionHold` from Claude Desktop without losing sessions**

`sessionRetentionHold`, deprecated in Claude Desktop v4.16336.0 (2026-11-03), keeps idle sessions that retention periods would otherwise delete, and that release and later ignore it from 12:00 PM PT on December 17, 2026. To keep those sessions, remove the key in this order:

1. Set all three retention periods to 3650 days in the configuration that sets them, and in every per-group policy that sets one.
2. Wait until devices have received the new periods.
3. Remove the key.

With a configuration server or the Enterprise Admin Console, set the periods there, not in the device profile.